`task.cancel`, called on the `worker.run()` task, is the way to shut down a Python SDK `EnvironmentWorker` for self-hosted Claude Managed Agents (beta). Canceling the task instead of killing the process lets the worker stop its in-flight work item and upload changed memory files before it exits. Register the cancel for `SIGINT` and `SIGTERM`, and suppress `asyncio.CancelledError` while awaiting.

```python
task = asyncio.create_task(worker.run())
loop = asyncio.get_running_loop()
for signum in (signal.SIGINT, signal.SIGTERM):
    loop.add_signal_handler(signum, task.cancel)
with contextlib.suppress(asyncio.CancelledError):
    await task
```